Before asking her staff to write up the lending routines at a tool library, Yolanda wants to know what the finished document will contain. The `/process-doc` skill in Anthropic's Operations plugin uses a Markdown template for its standard operating procedure (SOP). The template opens with the title and a header line:

```markdown
## Process Document: [Process Name]
**Owner:** [Person/Team] | **Last Updated:** [Date] | **Review Cadence:** [Quarterly/Annually]
```

That line records who owns the process, the date of the latest update, and whether it is reviewed quarterly or annually. Eight headings follow in order: Purpose, Scope, RACI Matrix, Process Flow, Detailed Steps, Exceptions and Edge Cases, Metrics, and Related Documents. RACI stands for Responsible, Accountable, Consulted and Informed. Related Documents holds links to related processes or policies.